To give a customer the ability to revoke a key, a business built on Claude lets the customer hold that key, because revocation is available to whoever holds it. The effect is scoped to the traffic that uses the key. Holding a bucket doesn't have to involve a key, which is an optional piece of the setup that Enterprise Frontier Safeguards (EFS) calls a customer's own bucket and key.